To trace and audit what an agent actually did, security and IT teams need records of its activity. In the Anthropic and Google Cloud webinar "Claude on Google Cloud: Monitoring and Securing Agents at Scale", those records are OpenTelemetry traces and audit events that arrive in Google Cloud Observability. The component that emits them, as the webinar describes it, is Anthropic's Claude Agent SDK.